**Using Claude when everything already runs through Google Cloud**

A logistics company is building a tool that summarizes delivery exceptions for dispatchers. Its engineers sign in through Google Cloud, and its finance team pays the Google Cloud bill. The developer wants the Claude API itself, without a separate channel for access and invoices.

Claude Models on Google Cloud (Anthropic managed) suits this case. It is the Claude API, and Anthropic runs it, but the developer reaches it through a Google Cloud project. Access and billing are handled by Google Cloud, which is where this company already manages both.

Google Cloud has two offerings for Claude models, so the name matters. The developer should look in Google Cloud Marketplace for the listing titled **Claude Models on Google Cloud (Anthropic managed)** and begin the account setup from there.